Linked billing, Anthropic's beta option for paying for Claude usage inside a partner's product, has one core eligibility requirement: the customer's Claude Platform organization must be billed directly by Anthropic. Two groups are excluded. Claude subscription plans (Pro, Max, Ultra, Team, and Enterprise) can't use linked billing, and neither can organizations that are billed through a cloud provider.